**I assumed my labmates all have to add the Claude Science plugin before they can look at the protein structures in a chat I shared. Is that right?**

No. Teammates in your Team or Enterprise organization don't need to add the **Claude Science** plugin, as long as your organization makes it available to them. When they open your shared Claude Science chat on a computer, they can explore figures, tables, protein structures, and other results in interactive viewers.

An organization setting does matter, though. The interactive viewers need **Artifacts** turned on in **Organization settings > Artifacts** (https://claude.ai/admin-settings/artifacts). If a teammate can't use the viewers, check that they're on a computer, that they belong to your organization, that the plugin is available to them, and that **Artifacts** is on.